Amara, a data journalist, built a Claude Code plugin that fetches figures from a statistics service. Her editor asked which servers it talks to, and she has been keeping that list in a comment at the top of a script.

She can declare the list in the plugin manifest, `.claude-plugin/plugin.json`, with the `network` field. It names the hosts the plugin reaches, using the same syntax as `sandbox.network.allowedDomains`, and requires Claude Code v2.1.328 or later.

```json
{
  "name": "stats-fetch",
  "network": { "hosts": ["api.example.com"] }
}
```

Running the validator lists those hosts:

```bash
claude plugin validate ./stats-fetch
```

The field is a declaration only. It doesn't allow or block any host, so listing a host grants no access and leaving one out doesn't stop the plugin from reaching it.